**An undetected TLS-inspecting proxy and compressed requests**

Large request bodies that Claude Code sends to `api.anthropic.com` over a direct connection are gzip-compressed by default, whether they are Claude API calls, telemetry or artifact publishes. Compression is already skipped when requests go through a proxy, a client certificate is configured, or `NODE_EXTRA_CA_CERTS` is set. That leaves the case of a TLS-inspecting proxy which Claude Code can't detect and which mishandles compressed requests. The remedy is to disable compression with the value `0` in `CLAUDE_CODE_GZIP_REQUEST_BODIES`.

```json
{
  "env": {
    "CLAUDE_CODE_GZIP_REQUEST_BODIES": "0"
  }
}
```